Copying from an old blog post, a developer building a bridge-bidding analyzer gives Claude a set number of tokens to reason with. The request names Claude Opus 5.6 and comes back as a 400 error.

The snippet used `thinking: {type: "enabled", budget_tokens: N}`, a Claude API form meant for older models. Opus 4.6+, Sonnet 4.6+, Fable and Mythos 5/5.1/5.2 use `thinking: {type: "adaptive"}` instead. Three models accept no other setting and return a 400 for `budget_tokens`: Claude Opus 5.6, Claude Sonnet 5.6 and Claude Opus 5.5.

In the Anthropic Python SDK, the repaired call drops the budget:

```python
with client.messages.stream(
    model="claude-opus-5-6",
    max_tokens=64000,
    thinking={"type": "adaptive"},
    messages=[{"role": "user", "content": "Evaluate this opening bid"}]
) as stream:
    for text in stream.text_stream:
        print(text, end="", flush=True)
```

The `enabled` form with `budget_tokens` remains the right one if the analyzer also calls an older model.